**Q: Which failures from the Claude Enterprise sign-out endpoint belong in my retry loop?**

Two statuses from the beta Admin API endpoint `POST /v1/organizations/users/{user_id}/sign_out` are temporary:

- **503:** A service that the request depends on is unavailable for now. Nothing rolls back: whatever the call managed to end remains ended, and sending it again ends the remainder.
- **429:** Your organization has exceeded the rate limit that Admin API endpoints share. Sign-out has no limit of its own, so your other Admin API traffic counts against the same limit. Read the `retry-after` response header to learn when to try again.

Resending is safe in both cases, because a request with nothing left to end returns 200.